A newly appointed head of AI at a retail chain is caught between two demands. The executive team wants more staff using agents and proof that the spending pays off. The security lead says people are wiring agents into company systems before anyone has reviewed them.

Runlayer, an AI security and enablement platform powered by Claude, describes this same situation in its Claude Marketplace listing. According to Runlayer, employees are running agents and connecting MCPs faster than security teams can see them, while AI leaders have to drive adoption and prove ROI (return on investment) without a playbook. Runlayer's stated answer addresses both sides at once: it says it gives every employee the "golden path" to build agents and delegate real work, with security and control built in. For the head of AI, that means pushing adoption through the same platform that provides the security controls.